The secret manager option of a self-hosted Claude Managed Agents server determines where vault credentials, the stored credentials that agents use, are kept. Four secret managers are supported: AWS Secrets Manager, Google Cloud Secret Manager, HashiCorp Vault, and Azure Key Vault. With this option, the server keeps the vault credentials in the one that you use.